**Giving memory to a deployment that runs on your infrastructure**

To equip a Claude Managed Agents (beta) deployment with memory when its tools execute in your own sandbox, make an API or SDK call. Looking in the Console will not work, because the deployment form leaves memory stores out for self-hosted environments. The omission does not mean that memory is refused: like sessions, such deployments turn away `file` and `github_repository` resources and allow a single type, which is `memory_store`.